The presentations specialist at a bank has to slot a new company profile into an existing pitch book, and she worries that it will arrive in a different shape from the other pages. When Claude builds the profile with the fsi-strip-profile skill, from the investment-banking plugin in Anthropic's anthropics/financial-services repository, the shape is fixed in advance. The skill requires a 4:3 aspect ratio, which it calls the standard investment banking pitch book format, and it marks this setup step as critical.

Slides are created with PptxGenJS, and the ratio is set as soon as the presentation object exists:

```javascript
const pptx = new pptxgen();
pptx.layout = 'LAYOUT_4x3';
```

That layout produces a slide 10 inches wide by 7.5 inches tall, the size on which the skill's first-page positions are based.